**Q: I'm new to this codebase and have to port our computer use agent to Claude Sonnet 5.6. What do I actually change?**

Start with the tool definition: put the `computer_toolset_20260801` toolset in place of the earlier computer use tool, since Claude Sonnet 5.6 answers earlier versions with a 400 error. Delete the beta header that went with the old tool.

Next, update the request and the agent loop, which is the code that runs Claude's actions and returns the results. With the toolset, Claude Sonnet 5.6 can issue several actions in a single turn, so a loop written for one action per turn needs rework.

Finally, remove any `fine-grained-tool-streaming-2025-05-14` beta header, which fails alongside the toolset, and set `eager_input_streaming: true` on each user-defined tool that needs it.